**Prompt caching and the position of a late result**

Prompt caching is supported with async tools in the Claude Messages API. A late result, sent for an async call later in the conversation, goes at the end of `messages`, so cached content usually stays unchanged. Two kinds of preceding response are exceptions. After an empty response, or one that you left out, the late result can invalidate the cache from the previous result on. Right after a response that ends at a `compaction` block, it can invalidate the cache from the call's latest result before the block on.